**Q: We built on MCP-UI's own messages (tool, intent, prompt). Do those have any counterpart in MCP Apps, or were they dropped?**

They have a counterpart. When SEP-1865, the Model Context Protocol proposal for MCP Apps (created 2025-11-21, Final status), chose how a UI and its host communicate, it listed MCP-UI's custom message protocol as an alternative. That protocol has message types like tool, intent and prompt. The SEP went with MCP's JSON-RPC instead, and it states that the MCP-UI message types can be translated into a subset of the JSON-RPC messages it proposes. The SEP preserves the design as accepted, so check the current specification for the authoritative message requirements before porting your code.